**Q: Pointing my Compose host at a different Claude Platform MCP tunnel by changing `TUNNEL_ID`. Any certificate limit I could run into?**

Yes: a tunnel can have at most two active certificates. The setup component (the `setup` service used with programmatic access in this research preview feature) normally reuses the certificate authority (CA) stored in `data/`. It generates and registers a fresh CA in only two cases: `data/` is empty, or `TUNNEL_ID` differs from before. Your change is the second case, so the cap applies. Look at the tunnel's certificates before you run setup. If both slots are taken, revoke one in the Claude Console first, then run:

```bash
export TUNNEL_ID=tnl_...
docker compose run --rm setup
```